**Q: Carousel specs for a Claude MCP App? Item count, what goes on each card?**

An inline carousel shows items side by side in the Claude conversation for horizontal browsing. Anthropic's MCP App design guidelines set these constraints for it:

* 3-8 items, for scannability
* An image, a title, and up to 3 lines of metadata on each card
* 1 optional CTA (call to action) per card
* Consistent card dimensions within a carousel
* Consistent visual hierarchy across cards

A search that returns twenty results therefore needs trimming to eight or fewer for the carousel. A card can go without a CTA, but it shouldn't carry two.